The inventory-planner skill in Anthropic's small-business plugin directs Claude always to subtract units already on order when working out a reorder quantity. Inbound stock appears as the last term of the formula, after the target stock level and the stock on hand:

```
order_qty = target − stock_on_hand − units_on_order
```

If the inbound quantity is unknown, the skill has Claude say that the number assumes nothing is inbound.